A real-time ticketing help desk syncs its Claude message batches into a local table. The Go developer wants to save progress after each group of results, so one continuous run of items does not fit.

The `.List()` methods of the Anthropic Go SDK suit this. `client.Messages.Batches.List()` fetches a single page as a standard response object. The items are in `page.Data`, and helper methods such as `.GetNextPage()` move forward when the code is ready:

```go
page, err := client.Messages.Batches.List(context.TODO(), anthropic.MessageBatchListParams{
	Limit: anthropic.Int(20),
})
for page != nil {
	for _, batch := range page.Data {
		fmt.Println(batch.ID)
	}
	// save progress for this page here
	page, err = page.GetNextPage()
}
if err != nil {
	panic(err.Error())
}
```

The loop runs until `page` is `nil`. Checking `err` afterward catches a failure from either the first call to the Claude API or a later page fetch.